Examination comes before editing when claude-opus-5-6 is given the text editor tool and a prompt that may involve files. The model works out what it has to see, which can be the contents of one file or the listing of a directory such as `src/`. That decision reaches the application in the Messages API response as a `tool_use` content block:

```json
{
  "type": "tool_use",
  "id": "toolu_02B19r91rw91mr917835mr9",
  "name": "str_replace_based_edit_tool",
  "input": {
    "command": "view",
    "path": "src/"
  }
}
```

The command that performs this examination is `view`.